`unset` clears four shell variables before a Docker Compose redeploy of an old self-hosted Claude Managed Agents release:

```bash
unset ANTHROPIC_BASE_URL ANTHROPIC_API_KEY ANTHROPIC_AUTH_TOKEN
unset CMA_SANDBOX_WORKSPACE_KEEP
```

If the three `ANTHROPIC_` variables stay set, Compose passes their values to the server, which uses them for model calls. If the fourth stays set, its terminal value overrides the `0` in `.env` that turns off idle cleanup, the deletion of idle sessions' `/workspace` files.